**What is Claude's enterprise search good for, concretely? I need examples to show my team.**

Enterprise search, the "Ask Your Org" project on Team and Enterprise plans, is particularly valuable in five areas:

- **Executive briefings:** "What happened yesterday while I was out?"
- **Project research:** "What are the current blockers on the Infrastructure project?"
- **Policy and process questions:** "What is our vacation policy?" or "How do I submit an expense report?"
- **Onboarding:** "How does our authentication system work?"
- **Performance reviews:** "Summarize team contributions to the Platform initiative"

Claude answers these by searching the work tools that have been connected to the project.